**Moving from Claude Opus 5.5 to Claude Opus 5.6: same bill?**

*If we switch our contract summarizer from Claude Opus 5.5 to 5.6, I assume the newer model has a higher rate?*

No, the rates are identical. Claude Opus 5.6 costs $4.00 USD per million input tokens and $20.00 USD per million output tokens, exactly as Claude Opus 5.5 does. That is why a cost estimate worked out for Claude Opus 5.5 is a usable guide for Claude Opus 5.6.

Equal prices do not guarantee an equal bill, though. Token counts can differ between the two models, and your cost is the rate multiplied by the tokens. For a firmer number, summarize a few of your contracts with `claude-opus-5-6` and price the token counts from those responses.